`reason` gives the cause of a denial on a `permission_response` Control block, the answer to a tool permission request in Anthropic's Compliance API remote session messages. Its values are `expired` (nobody answered in time), `no_user_present` (nobody was there to ask), `error` (the request could not be shown or answered), `policy` (a rule or setting refused the call), `stopped` (the turn was stopped) and `other`. The field is null when the call was allowed and when the cause is not known. More values may be added.